**Q: Log from our managed `PostToolUse` hook got shorter. Refused tool calls are missing. Why?**

Claude Desktop v6.28899.2 (2026-11-19) changed when those hooks fire. `PostToolUse` hooks defined in Claude Code's managed settings no longer ran for tool calls that were refused before the tool started. Since your hook is what writes the log, a call refused at that stage produced no hook run and no log line, and the release notes warned that logs written by these hooks lose those entries. The hook itself may be working correctly. From v6.28899.2, don't count on a managed `PostToolUse` hook's log to show calls that were refused before the tool began.